A revoked or disabled customer-managed key (CMEK) blocks Anthropic from decrypting what it protects once the key stops working on Claude Platform. The block lasts until you re-enable the key or restore Anthropic's access to it. Deletion is different: you can't undo deleting your key. A CMEK is the encryption key you hold in your own key management service, and organizations obtain access to it through Enterprise Frontier Safeguards (in beta) or Enterprise Data Controls.